Why does a spending cap in the Claude Managed Agents beta appear in quotation marks? The API was given a string type for this value so that floating-point rounding can never alter it. The unit matters just as much as the type, since the digits stand for US cents: `"125"` limits the session to $1.25 USD, not $125. This value is the `amount` inside the `max_list_cost` of the session's `budget`.